# How to prepare a CLI app's request for signing in with Claude

This how-to covers a command-line app that uses signing in with Claude (a beta feature whose behavior can change) as a public client, the client type that sends no client assertion.

**1. Register a local redirect URI.** The redirect URI is where the app receives the callback. Desktop and CLI apps can use `localhost`, `127.0.0.1`, or `[::1]`, whichever client type they are. If the port isn't fixed, register an asterisk in its place:

```
http://localhost:*/callback
```

**2. Send the real port at run time.** The asterisk belongs only in the registration. An app listening on port 51234 puts this value in `redirect_uri`:

```
http://localhost:51234/callback
```

**3. Choose scopes.** The `scope` parameter is required and carries one or more of `openid`, `email`, `profile`, and `offline_access`. All four are open to both client types. Include `openid` to receive an ID token, the token that identifies the person who signed in. Adding `email` puts their email address in that token and adding `profile` puts their name in it; each needs `openid` alongside it. A tool that shows only the address can ask for `openid email`.

**4. Generate a nonce.** The recommended `nonce` parameter is a random value no longer than 512 characters. `auth.claude.com` returns it in the ID token, and an app that sent one should check the returned value.

**5. Pick a request style.** A public client may make a standard authorization request, with the parameters in the query string, or a pushed authorization request, with the parameters in the request body.

**6. Keep client authentication minimal.** Among the client authentication parameters, `client_id` is the only one that a public client sends.